**Handling errored, canceled and expired requests in a Message Batch**

A request inside a Message Batch can succeed, error, be canceled or expire, and the Claude Cookbook example published October 8, 2024 branches on all four cases in Python. It makes this per-request check after the batch as a whole reports `"ended"`, and it opens the returned message (`result.result.message`) for successful requests alone. With the Message Batches API's `client.beta` methods, the field to branch on is `result.result.type`, whose handled values are `"succeeded"`, `"errored"`, `"canceled"` and `"expired"`.

```python
import anthropic

client = anthropic.Anthropic()
for result in client.beta.messages.batches.results(batch_id):
    if result.result.type == "succeeded":
        print(result.custom_id, result.result.message.content)
    elif result.result.type in ("errored", "canceled", "expired"):
        print(result.custom_id, result.result.type)
```